A developer expects two consecutive Claude requests to share a cached prompt prefix, yet the second one misses the cache. Locating the difference by hand in a long prompt is slow. Claude Platform can compare the request with the previous one and report the point at which the prefix changed, which explains the miss. This prompt caching feature is cache diagnostics.